**`Disallow: /` for an Anthropic bot**

`Disallow: /` is the robots.txt rule that blocks an Anthropic bot from an entire website. It follows a `User-agent` line naming the bot, and it belongs in the robots.txt file in the site's top-level directory. This example blocks ClaudeBot, the robot that collects potential training content:

```
User-agent: ClaudeBot
Disallow: /
```

The rule has to be added for every subdomain that the owner wishes to opt out.